Fewer than 60% mapped reads, more than 40% mitochondrial reads or more than 50% duplicates each count as poor for an ATAC-seq library. The acceptable bands are 60-80% for mapping, 20-40% for mitochondrial content and 30-50% for duplication. A good result means over 80% mapped, under 20% mitochondrial and under 30% duplicates. These thresholds are the ratings in the nf-core/atacseq 2.1.2 reference that ships with the bio-research plugin in anthropics/knowledge-work-plugins.